A migration rulebook should be "read-only for loop agents, writable for the human," but permission rules have no way to express that distinction. Protection therefore comes from prompts and reviewers. Each prompt is written to queue proposed amendments rather than apply them, and any diff within a batch that touches `RULEBOOK.md` automatically counts as a review finding. This is why the `settings.json` template of the Claude Code Migration Kit intentionally omits a deny rule for rulebook edits.